Listing sessions in Claude Managed Agents supported backward pagination starting June 30, 2026. Responses from `GET /v1/sessions` included two cursors, which are values that mark a position in the list: `next_page` and the new `prev_page`. To go back one page, a client passed the `prev_page` value as the `page` parameter:

```
GET /v1/sessions?page={prev_page}
```